A crossword publisher's clue-editing agent remembers which clues have already run. Its Python developer wants that list synced faster and removals merely reported, and has started writing a wrapper class because he can't see where such settings belong.

No wrapper is needed. With self-hosted Claude Managed Agents (beta), both settings are options of `EnvironmentWorker`, the SDK component that executes tools and syncs memory stores (files Anthropic keeps for the agent). Python accepts them in two places: the `client.beta.environments.work.worker()` factory or the constructor.

```python
from anthropic.lib.environments import EnvironmentWorker

worker = EnvironmentWorker(
    client,
    environment_id=environment_id,
    environment_key=environment_key,
    workdir="/workspace",
    memory_sync_interval=10,
    memory_sync_deletions="log_only",
)
```

This worker syncs every 10 seconds and only logs the deletes it would make. In TypeScript the equivalents go in the options object of `new EnvironmentWorker({...})`, and in Go they are fields of `environments.EnvironmentWorkerOptions`.